Cost questions about a Claude Managed Agents (beta) session come at two levels, and the Inspector side panel in the Claude Console session viewer (Developers and Admins only) handles both. For one thread's cost next to its status and context size, plus agent, model, and context usage on selection, use the Threads tab. For the whole session's cost as it accumulated, along with metadata and progress against a budget if the session has one, use the Session tab.